Whole organization is the fourth and last stage of the recommended Claude Enterprise rollout of unified Claude, the experience that joins chat and Cowork. It begins once the security review clears. The admin gives "Chat and Cowork unified" to the roles that don't have it yet, and sends the announcement to employees a few days before that access arrives.